`discovery` mode is a JWKS setting on an Anthropic federation issuer, used in Workload Identity Federation for the Claude API. With SPIRE, `issuer_url` holds the public URL of the SPIRE OIDC Discovery Provider. Anthropic requests `/.well-known/openid-configuration` from that address, reads the `jwks_uri` in the response, and follows it to retrieve the signing keys of the trust domain.

```json
{
  "name": "spire-prod",
  "issuer_url": "https://oidc-discovery.prod.example.com",
  "jwks": { "type": "discovery" }
}
```